A startup founder who does her own books gets a short summary of a crypto ledger export. One wallet catches her eye, and she is unsure whether the summary is all she can get or whether she may ask for more. The tres-report-analyzer skill, included in the TRES Finance plugin for Claude Code, addresses this in how it tells Claude to close a findings summary of a TRES Finance XLSX report. After the red flags, key metrics, notable items and action items, Claude is to end with a brief note about what the user can ask as a follow-up. The skill gives this example wording: "I can drill into any specific asset or wallet if you want a closer look". The summary itself is meant to be concise, and the closing note tells the founder that she can ask about that wallet next.